**Incident review: a Claude Opus 5.6 refactoring agent that said little and stopped early**

In this example incident, users of an agentic coding tool built on the Claude API and Claude Opus 5.6 reported three problems during long refactoring jobs.

*Edits began with no explanation.* In agentic coding, Claude Opus 5.6 can start calling tools before it shares a plan. The team added this to the system prompt:

```text
Before you start, tell the user in a sentence or two what you plan to do. While you work, give the user a short update alongside your next tool call whenever you start a major new part of the work, change your plan, or launch something slow.
```

*Longer updates never reached the screen.* The interface rendered only `text` blocks. Those carry the plan and most short updates, but Claude Opus 5.6 delivers an update longer than a sentence or two as a progress-update `thinking` block, and such blocks are empty by default. The team enabled the `thinking-display-updates-2026-08-18` beta and sent:

```json
{"thinking": {"type": "adaptive", "display": "updates"}}
```

With that setting, each progress-update block contains a summary of its update, and the model's reasoning remains hidden. The interface now displays `text` blocks plus every `thinking` block that has text.

*Long turns were cut off.* The team had sized `max_tokens` by looking at visible output alone. Thinking counts toward that limit even when it isn't returned, so the low value ended turns early. The correction followed Anthropic's recommendation for agentic coding with Claude Opus 5.6: `max_tokens` set to 128,000, with the response streamed.